`"adaptive"` is the one `thinking` type to set explicitly in a Messages API request to Claude Opus 5.6 (`claude-opus-5-6`). It selects adaptive thinking, which this model uses even when the `thinking` field is absent, so setting the type and leaving the field out give the same mode. Any other `thinking` setting can return a 400 error, whichever model the code ran on before. The C# and Go SDKs name the field `Thinking`. A Python request with the explicit form:

```python
client.messages.create(
    model="claude-opus-5-6",
    max_tokens=16000,
    thinking={"type": "adaptive"},
    messages=[{"role": "user", "content": "..."}],
)
```